`strict`, `defer_loading`, `allowed_callers` and `cache_control` are valid on an `advisor_20260301` definition, just as on any other tool definition in the Claude Messages API. They sit beside the parameters specific to the advisor tool, the beta feature that lets an executor model consult an advisor model. One of those specific parameters, `caching`, shouldn't be confused with `cache_control`: `caching` switches prompt caching of the advisor's own transcript on or off, while `cache_control` is the generic property.